**I came across an IAM policy for Claude Platform on AWS that denies only batch creation and file upload on a workspace. I'm new to this and can't work out why anyone would switch off those two features in particular. What is it for?**

That pattern suits a workspace that handles Zero Data Retention (ZDR) data, meaning data that must not persist server-side. Denying `aws-external-anthropic:CreateBatchInference` and `aws-external-anthropic:CreateFile` on the workspace's ARN keeps the principal holding the policy from submitting batches (`POST /v1/messages/batches`) or uploading files (`POST /v1/files`) there. Synchronous requests to `POST /v1/messages` remain usable, provided an Allow policy grants them, so the workspace can go on serving inference with those two features locked down.